A researcher renders charts many times a day with a script bundled in his Claude Code skill, and each run stops for a permission prompt. He approves the same command again and again.

A skill can run its bundled script without that prompt when the same variable appears in both the `allowed-tools` frontmatter and the body. `${CLAUDE_SKILL_DIR}`, the directory containing the skill's `SKILL.md`, is substituted in Bash rules in `allowed-tools` as well as in the markdown content.

```yaml
---
name: render-chart
description: Render a chart from a CSV file
allowed-tools: Bash("${CLAUDE_SKILL_DIR}/scripts/render.sh" *)
---

Run `"${CLAUDE_SKILL_DIR}/scripts/render.sh" <csv-file>` to render the chart.
```

Installed at `~/.claude/skills/render-chart/`, the skill has both occurrences expanded to that directory. The `allowed-tools` rule then matches the exact command that the body tells Claude to run.